A lab technician setting up a paired RNA and ATAC analysis hits two snags: the two datasets report different numbers of cells, and later the training is unstable. The troubleshooting table in the MultiVI reference of the bio-research plugin's scvi-tools skill covers both. It attributes different cell counts to cells missing in one modality, and the fix is to use common cells only, as the reference's pipeline does:

```python
common_cells = adata_rna.obs_names.intersection(adata_atac.obs_names)
adata_rna = adata_rna[common_cells].copy()
adata_atac = adata_atac[common_cells].copy()
```

For training instability, the table names imbalanced modalities as the cause, a modality being one kind of measurement such as RNA or ATAC. The solution it lists is to normalize feature counts.